To assemble a list of prospects or leads inside Claude, a user can filter on the employer's size, revenue and industry, and on each person's years of experience, skills, location, department, seniority and title. These nine criteria come from the Claude marketplace listing for RocketReach, the connector that does this list building.